**Comparison table: planning one reporting pipeline for several Claude platforms**

A company that runs Claude in more than one place can read history through the same pair of beta endpoints from the Usage and Cost Analytics API. `GET /v1/organizations/analytics/usage` returns token and request counts, and `GET /v1/organizations/analytics/cost` returns USD, with dimensions that include `product`, `actor`, `model`, `service_tier`, `workspace_id` and `api_key_id`. Authorization is what changes from one platform to the next.

| Platform | What authorizes the analytics calls |
| --- | --- |
| Claude Console organization | Admin API key or `org:admin` OAuth token |
| Claude Enterprise organization | `read:analytics` key |
| Claude Platform on AWS | IAM actions `ListAccountUsage` and `ListAccountCost` |
| Claude Models on Google Cloud (Anthropic managed) | `usageAnalytics.list` for `/usage`, `costAnalytics.list` for `/cost` |

Two platforms add a routing rule. On AWS, a request sees only the workspaces in the region of the endpoint it calls, so workspaces spread over several regions need a request for each region. On Google Cloud, calls go to the organization-level base URL.

Older history needs a separate plan. The analytics endpoints stop at 2026-01-01 and reach back no more than 456 days. The legacy Admin API reports have no such floor and cover those earlier dates, but their availability is uneven:

| Platform | `GET /v1/organizations/usage_report/messages` | `GET /v1/organizations/cost_report` |
| --- | --- | --- |
| Claude Console organization | Yes | Yes |
| Claude Models on Google Cloud (Anthropic managed) | Yes | No |
| Claude Platform on AWS | No | No |

A pipeline can therefore load 2025 tokens and dollars for a Console organization and 2025 usage for Google Cloud, while neither legacy report can supply them for AWS. The legacy reports are not in the SDKs, so that step uses raw HTTP.